An active CA, in a Claude Enterprise MCP tunnel, is a certificate authority (CA) that has been added to the tunnel and is neither revoked nor expired. A server certificate that you issue for the tunnel must be signed directly by such a CA. The server certificate must also be within its own validity period. Both rules apply only when you issue the server certificate.